**Timeline of a TRES Finance Onboarding, Step 1 to Step 8**

The tres-onboarding skill in the TRES Finance plugin for Claude Code takes a new entity, customer or account through eight steps, in the order below. For each step it directs Claude to invoke a dedicated skill.

**Step 1: Upload Wallets.** Claude invokes `tres-wallets-upload`, which guides the user through adding on-chain wallets, exchange accounts or both into TRES. When the wallets have been created, Claude is to confirm the count and proceed.

**Step 2: Data Collection (Commit).** A commit is the collection of on-chain data for wallets in TRES. Claude invokes `tres-data-collection-commit`, which triggers that collection for the wallets uploaded a step earlier. The commit may take some time, depending on how many wallets there are and on their history.

**Step 3: Validate Balances.** The balances held in TRES are cross-checked against on-chain sources.

**Step 4: Reconciliation.** Any balance gaps are reviewed and resolved.

**Step 5: Cost Basis.** The cost basis calculation is configured and run.

**Step 6: Export Unidentified Addresses.** Third-party addresses are extracted from the entity's transactions.

**Step 7: Import Contacts.** The identified addresses are labeled and imported back into TRES.

**Step 8: Rollup Rules.** Transaction aggregation is set up for high-volume wallets.

Read in sequence, the first two steps bring wallets and their on-chain data into TRES, steps 3 to 5 deal with balances and cost basis, steps 6 and 7 send third-party addresses out for labeling and bring them back, and step 8 handles aggregation.